A bike-share operator's release pipeline, written in Python, should give the field repair team a second plugin for Claude in Slack while keeping the one they already use.

The Claude Tag API, in beta for Claude Enterprise organizations only, does this by updating a Claude Tag Bundle, which gives Claude tools in attached Slack channels and workspaces. The update replaces the whole list, so the pipeline reads fresh and sends everything back with the new ID added. The Enterprise Admin API key needs `read:claude_tag` and `write:claude_tag`.

```python
client = anthropic.Anthropic()
bundle_id = "capp_011CZkZjLP1cWxj5EtMmdgbq"

current = client.beta.organization.claude_tag.bundles.plugins.retrieve(bundle_id)

result = client.beta.organization.claude_tag.bundles.plugins.update(
    bundle_id,
    plugin_ids=[*current.plugin_ids, "plugin_01Mr2wP7sU3aJ8vX5cY6nS9t"],
)

for plugin_id in result.plugin_ids:
    print(plugin_id)
```

The response holds the new list. Removing a plugin uses the same `update` call, with that plugin's ID left out.